Setting up a clinic and onboarding its students are separate jobs for separate people in Anthropic's legal-clinic plugin for law school clinics, part of the anthropics/claude-for-legal repository. A professor who wants to configure the clinic runs `/cold-start-interview` (full name `/legal-clinic:cold-start-interview`). The command that a professor does not run, because it is written for students learning the clinic's procedures and tools, is `/ramp`.